**What comes before authentication when calling Claude through Bedrock**

Authenticating and creating a client were not the starting point for a developer who wanted to reach Claude through Bedrock. Two installations came earlier, as recorded in the Claude Cookbook's retrieval augmented generation guide of July 2, 2024, which covered older Claude 3 models. One was an SDK for accessing Bedrock. The other, described as a fundamental prerequisite that had to be both installed and configured, was the AWS CLI.